A running coach wants Claude to plan a day of eating for one of her athletes, who has foods he must avoid. She wonders how much a single opening sentence can really convey, and whether she needs a long preamble first.

One clear, direct line can carry the whole task. Take this opening for a prompt to Claude:

```
Generate a one-day meal plan for an athlete that meets their dietary restrictions.
```

It immediately tells Claude three things. The action to take is to generate. The thing to create is a meal plan. The key constraints are that the plan covers one day, is for an athlete, and meets dietary restrictions. She can check her own first lines the same way, looking for an action, a result and constraints.